**Case study: generating a long game script with the Claude TypeScript SDK**

A studio wanted Claude to write branching dialogue for a role-playing game, with chapters of up to 200,000 tokens.

The first attempt sent `max_tokens` of 100,000 to Claude Fable 5.2 without streaming, and the TypeScript SDK refused it. The developers first blamed the Claude API, but the API has no such restriction. The check lives in the TypeScript, Python, Ruby, Rust and Go SDKs (Go spells the field `MaxTokens`) and applies to non-streaming requests over 21,333. Streaming got past it, and the team still collected one complete message from each stream.

The longest chapters exposed a second limit. Claude Fable 5.2 has a maximum of 128K output tokens with no batches beta ceiling listed, and the same is true of Fable 5.1, Fable 5, Mythos 5.2, Mythos 5.1 and Mythos 5. The extended output beta raises 128K to 300K in batches for Claude Opus 5.5, Opus 5, Opus 4.8, Opus 4.7, Opus 4.6, Sonnet 5.5, Sonnet 5, Sonnet 4.6 and Haiku 5.5. The studio moved those chapters to Claude Opus 5.5 in batches.

For shorter scenes, the team turned on Resumable Messages and planned to save any partial reasoning and replay it. That plan had to be dropped. A `thinking` block that is unfinished never appears in `content` and has no signature, so it can't be sent back. The client keeps the token, the only means of continuing that block.